**What limits the length of a compaction summary?**

When the Claude API condenses a long conversation through threshold compaction (beta header `compact-2026-01-12`, edit type `compact_20260112`), the summary it generates is subject to a length cap. That cap comes from the request's `max_tokens` parameter. A limit picked with only short chat replies in mind therefore also restricts the summary, so the value should leave space for a lengthy one. Anthropic's Python examples for `claude-opus-5-6` use `max_tokens=16000` even though their prompts ask for brief answers.